**Which of our RBAC Groups have Claude Code managed settings, and how do I tell which one ranks highest?**

Call the List RBAC Group Claude Code Managed Settings endpoint in the Claude beta API:

```
GET /v1/organizations/claude_code/managed_settings/rbac_groups
```

The response lists those of the organization's RBAC Groups that have Claude Code managed settings. It is sorted by precedence, highest first, so the first group in the list is the one that ranks above the rest, and each later group ranks below those before it. That single request answers both parts of your question.